An administrator who wants to give a teammate access to Claude Models on Google Cloud (Anthropic managed) has two locations to keep apart. Permission checks apply either to a workspace or to the Anthropic organization. The grant that supplies those permissions is made elsewhere: the administrator assigns the IAM role on the Google Cloud project.